A product manager at a travel booking startup keeps a spreadsheet of which speed options her team's models support. Her engineers had recently moved to Claude Opus 4.7, and she wanted to know whether the quicker way of generating output, already offered on the previous Opus model, had reached the new one.

Anthropic's changelog entry dated May 12, 2026 gave her the answer. Under the title "Fast mode now supports Claude Opus 4.7," it announced that the fast mode research preview had added Claude Opus 4.7. Fast mode generates output much faster at premium pricing. The entry carried the Beta label and listed API as the account type, so the announcement concerned API accounts. She recorded the date, the model, the Beta status and the API account type in her sheet.